**Object rules that disqualify a bucket**

Rules that delete objects, archive them, or lock them make a bucket unsuitable for agent files on a Kubernetes deployment of self-hosted Claude Managed Agents. A bucket is also ruled out if it isn't private or if other data lives in it. AWS users face one more condition, because the bucket and the server's identity must share an account. A bucket that clears these checks can serve as the file store for the preview Files API.